# The Account portal in Claude for Government

Everyone who holds a Claude for Government account has a set of personal pages called the Account portal. It is one area of the Claude for Government web portal, and its subject is the signed-in person: their account details, their usage limits, and their active sessions. It is not a tool for managing other people, and no action taken in it affects another user.

## Reaching it

The web portal runs in a browser. Its address is the agency's Claude for Government address with `/gateway` added to the end. Conversations with Claude do not happen there. People use Claude itself in a Claude app, such as Claude Desktop.

A regular user, meaning someone with no administrative role, arrives in the Account portal immediately after signing in. For that person the Account portal is the only visible part of the web portal.

## Identity and allowance

Two of the portal's tabs answer questions about a person's standing.

The **Account** tab describes who the user is and what access they have. It includes:

- name
- email address
- organization
- role
- seat tier

The **Usage** tab covers the personal allowance. It reports how much of that allowance has been used and when it next resets. The reset time matters because a limit that fills pauses the user's access until the reset arrives.

A user who wants to confirm their seat tier therefore opens **Account**, while a user who wants to know how close they are to a pause opens **Usage**.